A shop owner named Tomás keeps a spreadsheet of what his supplier sells. Each month he opens the supplier's catalog and copies names, prices, and stock status by hand, one row at a time.

This copying suits Claude Code with Chrome connected, a setup in which Claude drives a visible browser window through the Claude in Chrome extension. Tomás launches `claude --chrome` and types:

```text
Go to the product listings page and extract the name, price, and
availability for each item. Save the results as a CSV file.
```

Claude goes to the page, reads what is on it, and compiles the data into a structured format, here a CSV file. If a login page or CAPTCHA appears, Claude pauses and asks Tomás to handle it. He needs a Pro, Max, Ultra, Team, or Enterprise plan and a `/login` sign-in, because API key authentication isn't supported for Chrome integration.